**When should the nightly inventory job exit?**

A pharmacy-shelf restocking script runs overnight and must stop once Claude has finished its report. In the old Python version, built on the Messages API, the developer made that decision herself by breaking out of the loop when `response.stop_reason == "end_turn"`.

After moving to Claude Managed Agents (beta, header `managed-agents-2026-04-01`), she no longer decides when the loop is done. The session, which holds the agent's history server-side, emits a `session.status_idle` event when the agent has nothing more to do. With the event stream open through `client.beta.sessions.events.stream(session.id)` and the task already sent, her exit check becomes:

```python
for event in stream:
    if event.type == "session.status_idle":
        break
```

The test moves from a field on a response to the `type` of an event in the stream.